Claude Viewer (`roles/claude.viewer`) consists of every `get` and `list` permission on workspace resources in Claude Models on Google Cloud (Anthropic managed). This predefined IAM role cannot send messages or count tokens, as it lacks `messages.create` and `messages.countTokens`. Its read access goes beyond metadata, though: `files.get` lets it download file content, and `messageBatches.get` lets it download message batch results.